An assistant to a general counsel is assembling a one-page profile of Anthropic for a steering committee. Two lines are still blank: what outside standards the company has met, and which other companies it relies on to process data.

Anthropic's Claude for legal adoption roadmap fills the first line directly. Anthropic says it is ISO/IEC 42001:2023 certified for responsible AI management and SOC 2 Type II audited, with additional documentation available at trust.anthropic.com. The second line concerns subprocessors, and the same site is the place to look. Anthropic publishes a current list of its subprocessors at trust.anthropic.com and updates it as the list changes. Since the list can change, the assistant does better to point the committee to that address than to copy names into the profile.